`OrganizationRateLimitValue` is an object in the Claude API's organization Rate Limits reference. It carries two fields. The first, `type`, is a string that names the limiter type, meaning the kind of limit being described. The second, `value`, is a number holding the limit value configured for that limiter type.

```
OrganizationRateLimitValue object
  type: string
  value: number
```